**Time-awareness prompts**

Telling the model that time matters and showing it the elapsed time are two prompt changes for reducing latency on the Claude API. Their target is the typical task, and not only the tail, meaning the small share of slowest tasks. That sets them apart from a stop placed above what healthy tasks need, which rarely moves median latency. Pressure to finish can cost quality, so check the result on an evaluation.